The Machine plugin for Claude comes with skills that say when and how to use the user's own Machine, which the plugin connects to Claude. Four areas are named for it in the Claude marketplace listing: the user's to-dos, the user's promises, the user's people, and how the user writes.